**I deleted our External Storage through the Admin API, so Anthropic's grants in our Google Cloud project are gone too, right?**

They're still there. With customer-owned storage in Enterprise Frontier Safeguards (beta), an External Storage is only Anthropic's record of your Google Cloud Storage bucket, and the delete removes that record. Both the bucket and Anthropic's grants remain in your project afterward. The Claude Console, which calls the record a storage destination, behaves the same way: selecting **Delete** in the row menu under **Storage destinations** leaves the bucket and the grants in place. Neither route cleans up resources on the Google Cloud side.